**When a provider blocks a model over data retention in the Claude Office add-ins**

A cloud provider can turn down a particular model because of how the account is configured to retain data. Amazon Bedrock exposes this configuration as the data retention mode, while Vertex AI uses the term data sharing. A user of the Claude for M365 add-ins can get past the refusal by switching to another entry in the model menu. The alternative is to have the setting changed on the provider's side. The add-in reports this refusal as "This model requires a data retention setting".